**Could someone show a minimal Python snippet that drops one retired range from a Claude IP allowlist and keeps the rest?**

Read, filter, then replace. This uses Anthropic's Python SDK and the beta Admin API for the IP allowlist, and the SDK sends the `admin-ip-allowlist-2026-10-22` beta header for you:

```python
client = anthropic.Anthropic()

allowlist = client.beta.organization.ip_allowlist.retrieve()

keep = [r for r in allowlist.ip_ranges if r != "203.0.113.0/24"]

client.beta.organization.ip_allowlist.update(
    ip_ranges=keep,
    ip_ranges_version=allowlist.ip_ranges_version,
)
```

`retrieve()` supplies both the current ranges and the version that `update()` requires. Whatever you pass as `ip_ranges` becomes the entire list, so it must hold every range you want to keep. Omitted ranges are removed, which is how `203.0.113.0/24` goes away here, and also how a filtering bug could block your users.